# Code review: skill names in a Claude Code plugin

The pull request adds two skills to a plugin called `my-plugin`.

`my-plugin/skills/review/SKILL.md`:

```yaml
---
name: my-plugin:fancy
description: Review the current changes
---
```

`my-plugin/skills/login/SKILL.md`:

```yaml
---
description: Sign in to the staging site
---
```

**Comment 1: remove the prefix from `name`.** Claude Code namespaces skills in a plugin's `skills/` subdirectory automatically, and `name` only replaces the last segment of the command. Writing `name: fancy` already produces `/my-plugin:fancy`, where the directory alone would give `/my-plugin:review`. The prefixed form resolves to `/my-plugin:fancy` on v2.1.246 or later, because Claude Code detects the existing prefix and doesn't repeat it. From v2.1.216 through v2.1.245, however, Claude Code doubled the prefix in this situation.

**Comment 2: don't promise the short command.** The README tells users to type `/fancy`. That bare form invokes the skill only when no other command uses the name, so document `/my-plugin:fancy`.

**Comment 3: `login` is a reserved name.** The description of this change assumes bare `/login` will reach the skill in non-interactive sessions, since the built-in `/login` can't run there. The name stays reserved anyway, as do the names of other terminal-only built-ins. The two exceptions are `help` and `feedback`: in non-interactive sessions a plugin skill with either name keeps its bare command.

**Comment 4: if you later collapse this to one skill.** A `SKILL.md` at the plugin root has no skill directory to borrow a name from. Set `name` explicitly, since it supplies the full last segment (`name: review` gives `/my-plugin:review`). Leave it out and Claude Code falls back to the plugin's directory name.